**Writing user-facing messages for Claude web fetch errors**

A research app built on the Claude API should tell people why a link could not be read. The web fetch tool supplies an `error_code` for each failure, and the message should match what that code means. The quoted wording is a suggestion.

- `url_not_in_prior_context`: "Paste the link into your message." For security reasons, the tool fetches only URLs that already appeared in a user message, a client-side tool result, or an earlier web search or web fetch result.
- `url_too_long`: "That link is over 250 characters."
- `invalid_tool_input`: "That link isn't valid." Examples are a malformed URL or a scheme that is neither HTTP nor HTTPS.
- `url_not_allowed`: "That address is blocked." Keep this general, because several causes share the code: domain filtering rules, including your organization's settings, and Anthropic-side restrictions such as private addresses, `robots.txt`, or an apparent credential that you did not provide.
- `url_not_accessible`: "The page couldn't be loaded." The fetch failed with an HTTP error, which is different from being blocked.
- `too_many_requests`: "A rate limit was exceeded."
- `max_uses_exceeded`: "The maximum number of fetches was reached."
- `unavailable`: "An internal error occurred."
- `unsupported_content_type`: "That kind of file isn't supported." Avoid promising that other formats are always rejected. Text, HTML and PDF are supported, and the set can grow without notice, which makes this error unsuitable as a way to block types.
- `content_too_large`: "That file is too big for this request."